Tomás maintains a dashboard for a newsroom and wants a refresh button that reloads one channel's Claude configuration. He saved a channel object earlier and is about to pass its top-level `id` as the filter. That is the wrong field. A channel object from the Claude API carries two different identifiers:

```json
{
  "id": "id",
  "slack": {
    "channel_id": "C0456EFGH",
    "workspace_id": "T0123ABCD"
  }
}
```

On the beta Claude Tag List Slack Channels endpoint (`GET /v1/organizations/claude_tag/slack_channels`), the optional `slack_channel_id` query parameter takes Slack's identifier for a channel of the named workspace. That is the value under `slack.channel_id`, here `C0456EFGH`, and not the channel object's `id`. Tomás should send `slack_channel_id=C0456EFGH` with `slack_workspace_id=T0123ABCD`. The `data` array then holds that channel alone, or nothing when it is not set up.